A tooling developer stuck in a Model Context Protocol (MCP) design dispute plans to paste a link to an 80-comment thread and write "thoughts?" to someone more senior.

SEP-2148, the MCP Contributor Ladder (a Specification Enhancement Proposal created 2026-01-15, Final status), describes a more structured escalation process. First, she documents the decision at stake, the options that were considered, and the points of disagreement. Second, she presents this to the escalation authority, meaning the role that the SEP's escalation matrix assigns to her type of issue, together with a clear ask. Third, the authority does one of three things: provides binding guidance, requests more information, or escalates further if needed. Her message should therefore summarize the choices and state exactly what she wants decided, and she should be ready for a follow-up question or a referral upward instead of a ruling.